Gardeners photograph their beds from every angle, and a planting app asks Claude where each seedling is. Its developer wants to add `"transformations": {"oversized_image": "error"}` to the image blocks so that the Claude API refuses photos it would resize. Two doubts remain: will rotated phone shots stop being corrected, and can the other value, `"downsize"`, rescue enormous stitched photos?

Neither happens. With `"error"` set, orientation correction and format conversion proceed as usual. So does padding, which extends the bottom and right edges to a multiple of 28 pixels and never discards content. The hard limits are separate rejections: 8,000 px on the longest side, and a stricter per-image limit on requests with many images. The `oversized_image` setting never lets an image past them, so the app has to shrink such photos before sending.